**Searching for an activity that was never written**

You look up an attestation shown in Security posture results, search your logs for the event that created it, and find nothing. Your collector is not necessarily at fault. The attestation may have been made before the first activity recorded for that security control, or it may be one of the rare changes with no activity at all. Both situations follow from a limit of the Compliance API's Activity Feed: it does not record every change.